**Q: Should I write my own loop for handling multiple tool calls from Claude, or does the SDK have something for this?**

The SDK has the Tool Runner, and it is the recommended choice for most applications. It deals with Claude API responses that contain more than one tool call and formats the results for you, so you don't write that handling code.

Write the loop by hand when you need direct control over how the calls execute. Typical reasons are custom batching, a specific ordering of calls, or your own error handling. In the manual approach you collect the `tool_use` blocks, run them your way, and send one `tool_result` per call in a single user message, with the results placed before any text.